**Glossary: terms for streaming from the Claude Messages API in TypeScript**

**Stream.** The object returned by `client.messages.stream({...})` in the Claude TypeScript SDK. A `for await` loop over it yields events, each identified by `event.type`.

**`message_start`.** The opening event. It fires exactly once and carries the message metadata.

**Content block.** One piece of the response, such as a text block or a `tool_use` block (a tool call). Three event types describe it.

**`content_block_start`.** The announcement that a new text or `tool_use` block is beginning.

**`content_block_delta`.** An incremental update to a block's content, sent for each token or chunk. Generated text arrives here.

**`content_block_stop`.** The signal that one block has finished. It describes that block only.

**`message_delta`.** An update about the message as a whole. Code that works with raw events reads `stop_reason` (why generation ended) and usage from this event. Although both names end in "delta", content travels in `content_block_delta`, while the stop reason and token counts travel in `message_delta`.

**`message_stop`.** The closing event. It fires once and means that the message is complete.

**`finalMessage()`.** A stream method that resolves to the complete message. It can be called after the events have been iterated, so a program does not have to choose between live output and the finished object:

```typescript
const stream = client.messages.stream({
  model: "claude-opus-5-6",
  max_tokens: 64000,
  messages: [{ role: "user", content: "Name three rivers" }],
});

for await (const event of stream) {
  if (event.type === "message_delta") {
    console.log(event.delta.stop_reason);
  }
}

const finalMessage = await stream.finalMessage();
console.log(finalMessage.usage.output_tokens);
```

**`usage.output_tokens`.** The field on the final message that holds the number of output tokens.